A `server_timeout` stop in Resumable Messages, a Claude API beta feature, needs no resume procedure of its own. If the response carries a resumption token, the value used to continue the turn, the application resumes it as it resumes a `max_tokens` stop. Some stops have no token. At `max_tokens`, `server_timeout` or `pause_turn`, such a stop has a `resumption` field of type `unavailable` in `stop_details`. The Java and PHP SDKs call the outer field `stopDetails`, while the C# and Go SDKs use `StopDetails` and `Resumption`.